**Q: I've run quality teams for years and I like a decisive answer. Why does the root-cause-capa skill in Claude for Manufacturing treat a confident root cause as risky?**

The skill's reference on candidates and the 8D argues that a confident wrong root cause is worse than a ranked list, because it closes the investigation. It describes a sequence: everyone stops looking, a corrective action gets implemented against the wrong mechanism, and that action fails. The next occurrence is then a recurrence after a closed CAPA (corrective and preventive action), which the reference calls "the most serious finding in the vocabulary." For that reason the root-cause-capa skill has Claude offer ranked candidate causes instead of one unqualified answer.